**Questions and Answers: Oversight Checkpoints in a Claude Science Rollout**

Anthropic's Claude Science adoption roadmap spreads its oversight advice across three phases: foundation, pilot and scale.

*Can Claude Science be used with data that must stay in the lab?*
According to the roadmap, running as a local daemon makes it deployable where a SaaS product would not be, for groups handling NIH-controlled data, patient-level data, or sponsor IP that cannot leave the lab's machines. Before anyone points it at a controlled-data folder, though, quality, IT security and data privacy should review the install footprint, network allowlist and compute-dispatch targets.

*How is reproducibility checked in the pilot?*
An artifact from week one is tested in week four. Its provenance bundle goes to a different scientist, who must be able to re-run it cold. The roadmap describes this measure as specific to Claude Science.

*What changes in deployment at scale?*
Per-lab installs give way to a pattern that Research IT manages: each group gets a standard daemon host, the network allowlist is vetted, the skill catalog is curated and seeded from the pilot, and compute-dispatch targets are a defined set. Skills (such as a lab pipeline saved for reuse) and specialists that proved out in the pilot go to more groups.

*What must be decided first?*
Four governance questions should be settled before scaling rather than after:
1. Who owns each skill in the catalog?
2. How is a skill QC'd before it is shared beyond its author's group?
3. How are provenance bundles retained for analyses that feed regulatory or publication outputs?
4. How is the allowlist reviewed when a group requests a new external database?